A report that breaks off at `max_tokens` on Amazon Bedrock doesn't have to be regenerated from scratch, provided the model is Claude Haiku 5.5, Claude Sonnet 5 or 5.5, Claude Opus 4.8, 5 or 5.5, Claude Fable 5 or 5.1, or Claude Mythos 5 or 5.1. For those ten models, the Messages API can pause the turn and hand back a token that a later request uses to continue. The feature is called Resumable Messages. It has beta status on Amazon Bedrock and isn't offered in AWS GovCloud.